**`status` and the wait tool exist in Claude's beta SDK types**

`status` on tool results and the `wait_20261101` wait tool are part of the beta types in the Python and TypeScript SDKs, just as they are part of the standard types. An async tools program, which answers slow calls as running and completes them later, therefore keeps its logic when it moves to `client.beta.messages.create` for a beta feature such as server-side `fallbacks`. The edits are limited to the `create` call, including that feature's beta header, and the type names.